**Who controls inference traffic from Claude's Office add-ins**

When an organization's IT team decides how inference requests from Claude's Office add-ins are routed and logged, the add-ins are connected through a third-party platform: an LLM gateway, Amazon Bedrock, Vertex AI or Microsoft Foundry. When requests go straight to Anthropic, the user has signed in with a Claude account. That direct connection has one exception, namely organizations that run the add-ins from the Enterprise Admin Console. Members of such an organization get the feature set of the third-party platform path, including its changed and missing features.